**Microsoft 365 connector in Claude for Government**

The **Microsoft 365** connector, configured under Integrations on the Claude for Government admin portal's **Config** page, lets members reach their agency's Microsoft 365 content from Claude Desktop. That content includes SharePoint, OneDrive, Outlook, and Teams. Each member signs in with their own Microsoft account. The connector is off until an administrator enters a **Tenant ID** and a **Client ID**. It is separate from the Claude for Microsoft 365 add-in.